Three signs suggest a startup can move on to bigger agent projects: real work in several areas of the company is being done by agents, refined core capabilities see regular use by more than one person, and the engineers have learned practical lessons from putting agents into operation. Anthropic presents these as the marks of readiness for larger challenges in its article "Building AI agents for startups".